# Dependency Intake Review: `anthropics/anthropic` for Terraform

**Request.** A platform team asks to add a Terraform provider for managing Claude Managed Agents resources.

**Is it needed?** The requesting repository already runs its infrastructure through Terraform, so the provider fits. For a repository with no Terraform, the recommended route is the Anthropic CLI command `ant apply`, and the request would have been redirected there.

**Publisher.** The official provider has the Terraform Registry address `anthropics/anthropic`, and its code lives in the GitHub repository `anthropics/terraform-provider-anthropic`. No other provider is official. A provider runs with the credentials of whoever runs Terraform, so a look-alike name is grounds for rejection.

**Maturity.** The provider is in beta, and breaking changes are expected.

**Conditions of approval.**

1. The root module constrains the version. `~> 0.3.0` shows the form, and the team replaces it with the newest minor version on the Registry.

   ```hcl
   terraform {
     required_providers {
       anthropic = {
         source  = "anthropics/anthropic"
         version = "~> 0.3.0"
       }
     }
   }
   ```

2. `.terraform.lock.hcl` is committed to the repository.
3. Every child module that uses the provider declares the same `required_providers` entry with `source` and without `version`. When a module lacks the entry, `terraform init` looks for `hashicorp/anthropic` and stops. The remedy is the missing entry.
4. Laptops and build machines run Terraform 1.11 or later, the version that write-only secrets need.

**Decision.** Approved for `anthropics/anthropic` under these four conditions.